The `workflow_run.` prefix begins the name of all seven events that describe a dynamic workflow run in Claude Managed Agents (beta). A dynamic workflow run is what an agent in a multiagent session starts for work with many pieces. The suffix places each event in one of four groups. Creation has `created`. Status has `status_running`, `status_idle` and `status_ended`. Errors have `error`. Phases have `phase_started` and `phase_ended`. All seven appear on the stream of the session's primary thread, are returned when the session's events are listed, and have no webhooks.